The refund-request example of the ticket-deflector skill, in Anthropic's Small Business plugin, has two separate owner approvals. First the owner approves the draft reply. The PayPal refund is issued only after the owner answers Y to a distinct prompt that names the amount, the customer's name and email address, and the transaction ID. With the example's made-up data, the prompt reads: "Issue refund of USD 64.00 to Sarah M. (sarah.m@email.com) for transaction PP-3847-XXXX? Reply Y to proceed."